**Q: I'm writing an MCP client that reads Server Cards. Before I open a connection, is there any way to know whether it's even worth trying a given server?**

Check the card's `supportedProtocolVersions` field. In an MCP Server Card, the static metadata document for a remote Model Context Protocol server proposed by SEP-2127 (Final, created 2026-01-21), `supportedProtocolVersions` lets a client determine whether it can attempt a connection.

The field answers only that question. It says nothing about capabilities or extensions, which the initial card format leaves to live protocol negotiation. The card's protocol-version metadata also overlaps with what the `server/discover` RPC returns once an endpoint is known and reachable. The two SHOULD stay aligned, and if they disagree, clients SHOULD prefer the live `server/discover` values.